# Design note: scanning follows versions

Skill and plugin scanning on Claude Enterprise plans exists because a seemingly useful third-party skill or plugin could be written to misuse its access without drawing attention. The check for malicious content is triggered by an upload or an edit, ahead of the item running in the organization. Several rules of the feature are easier to remember as one idea: a result or an approval attaches to particular contents.

**Saving a skill made with Claude.** Each save brings a scan. Skills created with Claude and saved before November 13, 2026 were left unscanned and still work, but their next saved version is checked.

**Approving a flagged item.** An Owner, a Primary Owner, or someone whose role has the **Libraries** permission set to "Can manage" may select "Allow anyway" on a skill or plugin that was blocked or given a warning, where that option is shown. The approval is limited to that one version, and every later version goes through scanning again. While narrow in version, the approval is wide in audience: the scan's banner disappears for all people who have access to that version. For that reason it should follow an actual review and be given only when the item's origin is trusted.

**Disputing a block.** Uploading the same skill again with no changes produces the same result. Someone who believes a block was a mistake needs to edit the skill, dealing with whatever the scan flagged, and upload the edited version.